**Changing the font of the Claude Code chat panel in VS Code**

A different font or text size in the Claude Code VS Code extension's chat panel comes from the same chat font settings that style VS Code's built-in chat, so a change made for Claude Code affects the built-in chat as well. To find these settings, open VS Code's settings (`Cmd+,` on Mac, `Ctrl+,` on Windows and Linux) and search for `chat font`.